An operations analyst spots small bugs in internal tools most days but rarely reports them, since she doubts anyone will get to them. Her manager wonders whether adding an AI agent to the team's chat would change that habit.

Anthropic's Carvana case study describes that kind of shift. People at Carvana filed issues before Claude Tag, Anthropic's AI agent for Slack, was adopted, but they raised far more of them afterward. The reason given is that they knew Claude Tag would pick each issue up and carry it toward a fix. The case study presents this as a change beyond its two measured results, which were 56% fewer alerts in the retail science channel and 65% faster answers for the wholesale platform team.